Members of an Enterprise organization aren't automatically told when their owner makes Claude's browser extension available to them. If the owner wants people to know, a message through the company's own internal channels is the suggested route. This applies to enabling Claude in Chrome, the extension through which Claude acts on websites on a user's behalf.